**Building production apps and managing Retool with AI agents**

Someone who wants AI agents to build production apps and to manage Retool will find a plugin in the Claude marketplace that describes itself in those terms. Its tagline reads, in full, "Build production apps and manage Retool with AI agents." The plugin is named simply Retool, and the marketplace address for it is claude.com/marketplace/plugins/retool.